A developer at a brokerage is wiring up data connections and asks which figures a peer valuation workflow will need and where it looks first.

For the `/comps` command in Anthropic's anthropics/financial-services repository, which builds a comparable company analysis, the instruction to Claude is to prioritize MCP (Model Context Protocol) sources, if they are available, when gathering data. The preference is conditional on those sources being present.

The operating metrics to gather are Revenue, Growth, Gross Margin, EBITDA (earnings before interest, taxes, depreciation and amortization) and EBITDA Margin. The valuation metrics are Market Cap, Enterprise Value (EV), EV/Revenue, EV/EBITDA and P/E (price to earnings). The command also calls for additional metrics based on industry, such as Rule of 40 for SaaS companies.